RFC 8785, RFC 9162, C2SP tlog-tiles and C2SP signed note divide the Access Transparency transparency log (in beta, read through Anthropic's Compliance API) among them as follows:

- RFC 8785 (https://www.rfc-editor.org/rfc/rfc8785) gives the JSON Canonicalization Scheme used for leaves, the log entries made from events.
- RFC 9162 (https://www.rfc-editor.org/rfc/rfc9162) gives the Merkle tree, inclusion proof and consistency proof algorithms.
- C2SP tlog-tiles (https://c2sp.org/tlog-tiles) and C2SP signed note (https://c2sp.org/signed-note) give the wire formats for tiles, entry bundles and checkpoints.